Even one attached chat is enough to keep a classic project (the claude.ai project type that bundles chats) from being deleted through the Compliance API. The refusal arrives as status 409 carrying the error type `invalid_request_error`. Its message ends with the instruction "Delete or detach all chats, and try deleting the project again." Claude Enterprise organizations see this response from Delete project for as long as any chat remains attached to the classic project.